**Credentials files that point outside Google**

Three fields can get a Google credentials file rejected by Claude Desktop on 3P with Google Cloud's Agent Platform (formerly Vertex AI), from version 18.57950.2 on. The check runs before the file is used. It refuses a `universe_domain` other than `googleapis.com`, and a `token_url` or `service_account_impersonation_url` that lies outside Google's own services. Exempt on macOS and Linux are files changeable by root alone, kept in folders writable by root alone. After a refusal, requests fail with error details that include `This Google credential was refused`.